**Q: I tried matching blocked connectors against the `mcpsrv_` IDs of our enabled connectors in Claude Enterprise and nothing lines up. Aren't they the same ID?**

They're two different identifiers. In a Connector Request Block, which stops members from asking for a directory connector in claude.ai, `directory_connector.id` is the tagged ID of the directory listing and starts with `mcpd_`. That value is the same for every organization, because it names the listing itself.

The `mcpsrv_` ID belongs to an organization's enabled connector and is distinct from the listing's ID, so comparing the two won't produce matches. Blocks returned by `GET /v1/organizations/connector_request_blocks` in the beta Connectors API carry the `mcpd_` form.